The owner of a small bicycle shop likes the idea of an assistant rewriting his thin product descriptions, but he worries about new text reaching shoppers before he has read it. In Anthropic's anthropics/commerce-agents repository, the merchant agent's catalog-listings skill answers this with a three-step workflow for Claude. First, read the listing record. Second, write the weak or missing content out in full. Third, stage it with the `stage_listing_update` tool.

Staging means the change is proposed and held, not published. The skill states that the live listing changes only after the operator, the staff member working with the agent, approves. The repository's README says the same about the merchant agent generally: every merchant write is staged until a person approves it. The shop owner therefore sees the finished text before any shopper does.